Integration tests for a dog-walking scheduler simulate a failing server and expect one outgoing request. They count three. Meanwhile the production invoice job wants more persistence than usual.

The extra requests come from the Anthropic TypeScript SDK, which retries by default. `maxRetries` starts at 2, giving three attempts in total when a request meets a connection error, a timeout, a 408, 409 or 429 response, or a 5xx server error. The test client can disable this for all requests, and the invoice call can ask for more on its own:

```typescript
const client = new Anthropic({ maxRetries: 0 });

await client.messages.create(
  {
    max_tokens: 1024,
    messages: [{ role: "user", content: "Summarize this month's walks" }],
    model: "claude-opus-5-6"
  },
  { maxRetries: 5 }
);
```

If a response carries an `x-should-retry` header, the SDK follows that header instead of the status code.